Claude Haiku 5.5 follows the general, any-model rules for choosing between the 5-minute and 1-hour prompt cache, not the rules that favor keep-alive requests (extra calls that refresh the 5-minute cache). It reads the cache at the standard 0.1x the input price, against 0.05x on Claude Opus 5.5 and Claude Sonnet 5.5. By list prices, each keep-alive therefore costs twice as much relative to input as it does on those two models.